**Q: Helm install of the Claude Platform MCP tunnel finished, test request fails. Where do I look?**

Start with the pod logs, then use Anthropic's troubleshooting guidance for MCP tunnels on Claude Platform (research preview), which helps diagnose three kinds of problems: connectivity, TLS, and routing. It lives at https://platform.claude.com/docs/en/agents-and-tools/mcp-tunnels/troubleshooting.

For a stack installed with the Anthropic Helm chart, read the logs of both the proxy and cloudflared containers:

```bash
kubectl -n mcp-tunnel logs deploy/mcp-tunnel -c mcp-proxy
kubectl -n mcp-tunnel logs deploy/mcp-tunnel -c cloudflared
```

On connectivity, the cluster needs outbound access to `api.anthropic.com` (443 TCP) and the tunnel edge (7844 TCP and UDP). On routing, the `<route>` in `https://<route>.<your-tunnel-domain>/<path>` must be a key from `gateway.config.routes`, and your MCP server must be reachable from the cluster at the configured address.